With Resumable Messages, which are in beta on the Claude API, a `pause_turn` response is continued using its resumption token. `pause_turn` is the stop reason returned when the API pauses its server-side tool loop on a long-running turn. The token matters for any request that enables the feature: a continuation that enables Resumable Messages and carries no token can return a 400 error.